`agents/code-reviewer.md` and `agents/test-generator.md` are the two agent files in the standard plugin example of plugin-dev's plugin-structure skill (anthropics/claude-plugins-official). Each starts with YAML frontmatter, a metadata block between `---` lines, holding a `description` and a `capabilities` list. Markdown sections on expertise, process and integration with skills follow. The test generator in this `code-quality` sample opens with:

```markdown
---
description: Generates comprehensive test suites from code analysis
capabilities:
  - Analyze code structure and logic flow
  - Generate unit tests for functions and methods
  - Create integration tests for modules
  - Design edge case and error condition tests
  - Suggest test fixtures and mocks
---
```